**Cases that don't trigger "Agent would be spawned with zero tools"**

Claude Code's "Agent would be spawned with zero tools" refusal applies when a subagent's `tools` entries all fail to match a usable tool. Omitting the `tools` field never triggers it. Two other setups also skip it: a `tools` list left empty, and a list whose every entry is removed by `disallowedTools`. In those two cases Claude Code launches the subagent, and the subagent has no tools.